**Giving an agent your own tools without launching another process**

Developers using the Claude Agent SDK sometimes want Claude to call tools that they write themselves. Those tools can live right in the application's code, with no extra server process to start beside the agent and no remote URL to connect to. The feature that makes this possible is the SDK MCP server, a Model Context Protocol (MCP) server that runs in-process within the SDK application. Existing servers that ship a launch command or a URL use stdio or HTTP/SSE instead.